`mail.password` carries the label "environment only" among the email settings of a self-hosted Claude Managed Agents server. It never appears in the settings file, and the server gets it from the environment variable `CMA_MAIL__PASSWORD`. On Kubernetes, the value is added to the `cma-server-keys` Secret, or to the Secret named in `server.secretName` if that is set. On Docker Compose, it is added to `.env` in single quotes.